Three tickets sit unordered on the board of a team whose warranty-claim summarizer, used by appliance makers, runs on Amazon Bedrock and Microsoft Foundry: send customer IDs, link cloud accounts, register customers. The goal is for Anthropic to attribute each request to a manufacturer.

Claude Platform's user profiles, one per end customer, fix the order:

1. Create the profiles in a Claude API organization, since Bedrock, Vertex AI and Foundry have no `/v1/user_profiles` endpoints. For Bedrock and Vertex AI, an organization on Claude Platform on AWS also works.
2. Link the cloud side to that organization: the AWS account, the Google Cloud project, or the organization holding the Foundry resource.
3. Only then send each profile ID.

On Foundry this applies only to deployments hosted on Anthropic. On Bedrock, only certain models and endpoints take the ID, sent as a top-level `user_profile_id` body field, and elsewhere it can return a 400.